# Decision guide: where to look when a cloud-provider run of Claude Code GitHub Actions fails

Claude Code GitHub Actions can send inference through Amazon Bedrock, Google Cloud's Agent Platform or Microsoft Foundry in place of the Claude API. In a working setup, an `@claude` mention in an issue or pull request comment gets an answer from Claude, posted as a comment in that same issue or pull request. When the answer never arrives, classify the failure before changing anything. Most failures are either authentication errors or trigger and CI problems, and each calls for a different investigation.

**Is it an authentication error?**

Look at your OpenID Connect (OIDC) setup first. With a cloud provider, the workflow authenticates by presenting an OIDC token that your cloud account has been configured to trust. A misconfiguration of that arrangement is the usual cause, on AWS, Google Cloud and Azure alike.

**Is it a trigger or CI problem?**

Treat it as you would in a workflow with no cloud provider. These problems behave identically whether the action calls the Claude API or runs with `use_bedrock`, `use_vertex` or `use_foundry`. Two existing references therefore apply: the troubleshooting guidance on the main Claude Code GitHub Actions documentation page, and the FAQ in the `anthropics/claude-code-action` GitHub repository.

| Kind of failure | Where to start |
| - | - |
| Authentication error | The OIDC configuration |
| Trigger problem | Main page troubleshooting and the action's FAQ |
| CI problem | Main page troubleshooting and the action's FAQ |

This split covers the usual cases. It is a starting point for diagnosis and does not list every possible failure.